# Comparison: where Claude Code gets information beyond plain files

Five built-in Claude Code tools, plus one companion for reading events, bring in information from running processes, language servers and MCP (Model Context Protocol) servers.

| Origin of the information | Tool | What Claude gets |
| :- | :- | :- |
| A background command or a WebSocket | `Monitor` | Each output line, or each incoming message as an event |
| Language servers | `LSP` | Definitions, references, type errors and warnings |
| Connected MCP servers | `ListMcpResourcesTool` | A list of exposed resources |
| One MCP resource | `ReadMcpResourceTool` | The resource at a given URI |
| MCP servers that offer events | `McpEvents` | A list of events and a subscription to one |
| Events and queued notifications | `ReadNotifications` | MCP events, plus notifications queued for a cloud or Remote Control session |

`Monitor` and `McpEvents` both deal with things that happen over time, but their inputs differ. `Monitor` runs a command in the background so that Claude can react to log entries, file changes or polled status mid-conversation. `McpEvents` works with events that a connected MCP server offers, and `ReadNotifications` is the tool that reads them.

The resource listing has one exclusion. `ListMcpResourcesTool` omits MCP Apps UI resources, which are pages for a host application to render.

Consider a debugging session. `Monitor` feeds Claude a log line that names a failing function. `LSP` then lets Claude jump to that function's definition, find its references, and see any type errors or warnings.